Several filings on an assistant corporate secretary's list are late or have no information at all, and he would like to clear them one at a time instead of all at once.

In the corporate-legal plugin from Anthropic's anthropics/claude-for-legal repository, the entity-compliance skill picks its mode from the flag given, and his case calls for Mode 3c:

```
/entity-compliance --sweep
```

`--sweep` walks through unknown or overdue items one by one. The other flags route elsewhere. No flag or `--init` runs Mode 1, which initializes the tracker from the entity table. `--report` runs Mode 2, surfacing upcoming deadlines and overdue items. `--update` runs Mode 3a for a manual status update, or Mode 3b with a `--from-report` upload. `--audit` runs Mode 4, a full health audit, and `--export` runs Mode 5, producing a CSV or table export.